Returning from leave, the maintainer of a code-review bot finds several Claude API cost changes in various states and can't tell which are live, which are ideas, and which should come next.

In a `/claude-api cost-optimize` report, the proposed changes answer both questions. They are numbered in application order: free wins that keep quality intact, then effort and budgets, then model choice. Each carries one of three tags: *applied and measured*, *proposed*, or *needs an eval*. For the bot, the list might read:

```
1. Prompt caching on the static prefix - applied and measured
2. Specify the output shape with an example - proposed
3. Lower effort one notch - needs an eval
4. Drop a model tier - needs an eval
```

This numbering is separate from the report's shortlist table, which ranks by savings ceiling.